**Asking a Python agent for nested, schema-checked data**

Suppose an agent should return a plan containing a list of steps, each with its own fields. In the Python Claude Agent SDK, one class models a step and a second class refers to it as `list[Step]`, both inheriting from Pydantic's `BaseModel`. The outer class produces the JSON Schema through `model_json_schema()`. What connects that schema to `query()` from `claude_agent_sdk` is `ClaudeAgentOptions(output_format=...)`, supplied as the `options` argument, which requests a structured output.

```python
import asyncio
from pydantic import BaseModel
from claude_agent_sdk import query, ClaudeAgentOptions, ResultMessage


class Step(BaseModel):
    description: str
    estimated_complexity: str  # 'low', 'medium', 'high'


class FeaturePlan(BaseModel):
    summary: str
    steps: list[Step]
    risks: list[str]


options = ClaudeAgentOptions(
    output_format={"type": "json_schema", "schema": FeaturePlan.model_json_schema()}
)


async def main():
    try:
        async for message in query(
            prompt="Break dark mode support for a React app into steps.",
            options=options,
        ):
            if (
                isinstance(message, ResultMessage)
                and not message.is_error
                and message.structured_output
            ):
                print(message.structured_output)
    except Exception as error:
        print(f"Session ended with an error: {error}")


asyncio.run(main())
```